**Claude Sonnet 4 to Claude Sonnet 5.6: two steps no other starting model has**

The text editor tool and the code execution tool must be updated in Messages API code that moves from Claude Sonnet 4 to Claude Sonnet 5.6. The same code must handle the context window stop reason. Among the starting models, only Claude Sonnet 4 lists these two steps. Because the Claude Sonnet 4 path also covers earlier Sonnet models, such as Claude Sonnet 3.7, those migrations include them as well.